After a speed-tuning pass, an astronomy club's observation-planning agent checks in with its stronger partner model far less than it did last month. The prompts are unchanged. The developer only lowered one setting to get quicker replies.

That setting, effort, interacts with Claude's advisor tool. The tool (beta, type `advisor_20260301` in a Messages API request's `tools`) lets an executor model such as Claude Sonnet 5.6 ask a higher-intelligence advisor such as Claude Opus 5.6 for a plan mid-generation. Lower effort can make the executor call the advisor less often.

Measure the effect on your own models and tasks. Run the same observation-planning jobs at each effort level you are considering, once with the advisor tool and once without it, and compare results alongside how often the executor consulted.